Daniel bills clients for consulting calls held on Zoom and wants a log noting when each call opened, when it closed and how long it ran.

Two Zoom WebSocket events cover this, as documented in the WebSockets event reference of the partner-built Zoom plugin in Anthropic's knowledge-work-plugins repository. `meeting.started` is triggered when a meeting begins. Its sample `payload.object` (the event-specific data) has `id`, `uuid`, `host_id`, `topic`, `type`, `start_time` and `timezone`. `meeting.ended` is triggered when a meeting ends, and its sample looks like this:

```json
"object": {
  "id": 1234567890,
  "uuid": "abcdefgh-1234-5678-abcd-1234567890ab",
  "host_id": "xyz789",
  "topic": "Weekly Team Sync",
  "start_time": "2024-01-25T10:00:00Z",
  "end_time": "2024-01-25T11:05:00Z",
  "duration": 65
}
```

Of the two samples, only `meeting.ended` has `end_time` and `duration`, and only `meeting.started` has `type` and `timezone`. Daniel can open a log entry on the first event and complete it on the second.